**Design note: where the instructions live in a Claude API orchestration mode**

An orchestration mode makes multiagent fan-out the default for a session. Anthropic's example divides its instructions between two places, and the division is deliberately lopsided.

*The tool description holds the contract.* The orchestration tool, named Workflow, carries four kinds of guidance in its description:

- The opt-in rule that governs when the tool may be used.
- The standing consent that takes effect while the mode is on.
- Granularity guidance for deciding how wide the fan-out should be.
- Quality patterns the model can draw on: a verification wave, a completeness critic, and multiphase sequencing.

Standing consent means permission granted once for the duration of the mode. Under it, the model is told to author a workflow and run it for every substantive task, with no confirmation step beforehand.

*The reminders are pointers.* The mode is announced through mid-conversation system messages, on models and platforms that support them, and these messages say little. The refresher is "Orchestration mode is still on. Use the Workflow tool; see its standing consent section." The exit notice is "Orchestration mode is off. The Workflow tool's standard opt-in rule applies again." Each one states the mode and refers back to the Workflow tool.

One tool therefore serves both states. While the mode is on, the model is to scout a substantive task itself and then distribute it to parallel subagents by default, aiming for maximum thoroughness. Once it is off, that identical tool is opt-in per request.

*Subagent tooling.* Subagents receive a `report_findings` tool, which makes their results arrive as structured JSON and not as prose. Shell access comes from `bash_20250124`, the Anthropic-defined bash tool, executed locally.